**Q: I've heard Airwallex can't email an invoice programmatically, so invoice-chase reminders for Airwallex invoices go through my mail with a link. Is that accurate?**

That's accurate. The invoice-chase skill in Anthropic's Small Business plugin notes that Airwallex Billing has no API to email an invoice, so the reminder goes out through the mail connector or comes back as copy. The pay link in it is the invoice's `hosted_url`, or `pdf_url` when there is no hosted page. Which one you get depends on the invoice type: `hosted_url` is present only for `CHARGE_ON_CHECKOUT` invoices, and an `OUT_OF_BAND` invoice, meaning one paid by bank transfer, may carry only `pdf_url`.